A small business looking for federal contracts or grants needs to know where postings appear and how to ignore the many that don't fit. Anthropic's Small Business plugin addresses both needs inside its grant-rfp-writer skill. The guidance on where opportunities are posted, and on narrowing a daily feed to a handful worth attention, sits in a reference file named `opportunity_sources.md` in the anthropics/knowledge-work-plugins repository on GitHub.